Rahul administers Claude Code for a small design agency with no plugin catalog of its own. He wants staff to receive recommendations from Anthropic's official marketplace, and he has been hunting for a repository address to enter in the settings.

He doesn't need one. In managed settings, `pluginSuggestionMarketplaces` is the allowlist of marketplaces whose plugins Claude Code may suggest, and for the official marketplace the name by itself is sufficient:

```json
{
  "pluginSuggestionMarketplaces": ["claude-plugins-official"]
}
```

The reason is that `claude-plugins-official` can be registered only from the official Anthropic source, so there is nothing further to declare. The exception is limited to that marketplace. If the agency later builds its own, Rahul will have to list its name and also declare its source in `extraKnownMarketplaces` or `strictKnownMarketplaces`.